The `file:` argument of `client.files.upload`, the Claude Files API upload method in the Anthropic Ruby SDK (1.64.0 or later), does not read a plain `String` as a location on disk. The string itself becomes the contents of the uploaded file. Passing `"report.pdf"` therefore stores those characters and never opens the PDF.

```ruby
require "pathname"

# Uploads the text "report.pdf" as the file's contents
client.files.upload(file: "report.pdf")

# Uploads the PDF stored at that path
client.files.upload(
  file: Anthropic::FilePart.new(Pathname("report.pdf"), content_type: "application/pdf")
)
```